**Q: How do I check who's in a meeting right now with the Zoom plugin's dashboard example, and what happens for an unknown ID?**

Call `GET /api/meetings/:meetingId/status`. In the meeting dashboard example (partner-built/zoom-plugin in anthropics/knowledge-work-plugins), a meeting the server isn't tracking returns HTTP 404 with the error "Meeting not tracked". A tracked meeting returns counts rather than names:

```javascript
res.json({
  id: meeting.id,
  topic: meeting.topic,
  status: meeting.status || 'scheduled',
  participants_in_meeting: meeting.participants.filter(p => p.status === 'in_meeting').length,
  total_participants: meeting.participants.length,
  events_count: meeting.events.length,
  last_event: meeting.events[meeting.events.length - 1]?.type
});
```

The `status` field defaults to `'scheduled'` when none is set, and `last_event` gives the type of the most recent logged webhook event.